**Is there anything in the Claude marketplace for searching academic research papers? I remember seeing something called Consensus, but I'm not sure that's what it does.**

You remember correctly. Consensus is a plugin listed in the Claude marketplace, at claude.com/marketplace/plugins/consensus, and research search is its stated purpose. The listing describes it as a "Consensus MCP server for AI-powered search across peer-reviewed scientific research papers." What the plugin provides, then, is the Consensus MCP server, and the material that it searches is scientific literature that has been through peer review. The Consensus listing page also has an "Add to Claude" link, which opens in a new tab.